The trust relationship for Zoom Video SDK BYOS (Bring Your Own Storage) Cross Account Access determines who may assume the customer's IAM role. In the Zoom plugin for Claude, it names Zoom's ARN as the AWS principal, allows `sts:AssumeRole`, and adds a `StringEquals` condition on `sts:ExternalId` set to the customer's Zoom account ID:

```json
{
  "Version": "2012-10-17",
  "Statement": [
    {
      "Effect": "Allow",
      "Principal": { "AWS": "Zoom_ARN" },
      "Action": "sts:AssumeRole",
      "Condition": {
        "StringEquals": { "sts:ExternalId": "YOUR_ZOOM_ACCOUNT_ID" }
      }
    }
  ]
}
```